**Prompt cache clock icon without minutes**

The prompt cache clock in the Claude Code VS Code extension appears as an icon with no minutes in two situations: when its countdown has run out, and right after the conversation is compacted. It stays that way until the next response. Once the countdown ends, the cache has likely expired, so the reply to the next message can be slower and more expensive while the cache rebuilds. When the five-minute lifetime keeps running out between messages, choose the TTL (cache lifetime) yourself, for example by setting `promptCacheTtl` to `1h` in Claude Code v2.1.242 or later.